A sales director notices that her reps each ask AI tools similar questions in private windows. One rep's useful analysis of an account never reaches the others, and the same work gets done twice.

Claude Tag, Anthropic's product for using Claude in Slack by typing @Claude, works as a shared resource in a channel. Claude surfaces what matters to the whole channel, not just to the person who asked. Everyone sees the work, and anyone can build on it.

In the director's case, a rep would tag @Claude in the sales channel and ask the question there. The result is then visible to the other reps in that channel, and a colleague can continue from it without starting over.